**Q: Before I show this to our contracts team, what does the upcoming-renewals report from renewal-tracker look like?**

The renewal-tracker skill, in the commercial-legal plugin of Anthropic's claude-for-legal repository, gives its Mode 2 report one table per urgency band (cancel-by deadline in 0–13, 14–44 or 45–89 days). Every table uses the same columns:

```markdown
| Counterparty | Cancel by | Renewal date | Annual $ | Owner | Notes |
|---|---|---|---|---|---|
| [name] | **[date]** | [date] | $[n] | [email] | [notes] |
```

A checklist of recommended actions follows the tables. One template item is to ping the business owner with "do we want to keep this?" Another applies where renewal pricing is uncapped: get a quote from an alternative vendor before the team loses leverage.